**A downtime row with impossible times**

"DOOSAN-PUMA-07, 4 Aug: ends 14:01 after starting 14:05, 56 minutes stated, not counted." A note like this appears next to a downtime ranking when a row's times cannot be trusted, either because it finishes before it begins or because its stated duration conflicts with its start and end. The stoppage is counted as an event, but its minutes enter no total and no minutes ranking, and no replacement number is chosen. The dataset flags these rows `end_before_start` or `duration_mismatch`, and the handling is defined by `daily-production-report` in the Claude for Manufacturing plugin.